**The overflow rule for the quick first pass**

The overflow rule applies when the quick first pass of a Claude API latency sweep, a screening run on a subset of eval tasks, cannot hold every configuration of model, effort and thinking. Configurations with the highest measured cost and seconds per task are put off. List price is never the criterion. Each model keeps a place at its default settings, which ensures that no model is left out whole.